To combine Claude's coding and file-editing strengths with the place where teams already collaborate in Notion, Notion built on Claude Managed Agents, and the result is called External Agents. A demo of that work follows the agent build in the Anthropic webinar "How to ship and scale agents with Claude Managed Agents," and it is given by Notion Product Manager Eric Liu.